The Typography section of a Claude design system is where font files are uploaded. Naming a font on the design system's page is not enough, because Claude can't use a font that has no file. If your fonts were replaced by other fonts in what Claude made, upload the font files in Typography. A design system records a company's colors, type and components so Claude can apply them to decks, designs and prototypes, and the feature is in beta on Pro, Max, Ultra, Team and Enterprise plans.